`server.registerTool()`, `server.registerResource()` and `server.registerPrompt()` are the APIs that Anthropic's mcp-builder Node/TypeScript guide tells developers to use in v1 of the MCP (Model Context Protocol) TypeScript SDK. It forbids the old deprecated alternatives, such as `server.tool()`, `server.setRequestHandler(ListToolsRequestSchema, ...)` and manual handler registration. The stated reason is that the `register*` methods provide better type safety and automatic schema handling, which makes them the recommended approach. The guide applies to projects already on v1.